**Decision guide: does the Benchling integration in Claude fit your role?**

The Benchling integration connects Claude to data in the Benchling R&D platform. People ask questions in Claude and get clear summaries that link back to the source experiments, notebooks and structured records, with existing Benchling access permissions left intact. Find the need below that matches yours.

**You need the right data to choose your next experiment.** Bench scientists and research associates use the integration to quickly find and summarize data, whether it sits in Benchling or in external sources, and then decide on next steps.

**You plan a project and need to know where it stands.** For team leads and project managers, the integration offers concise summaries of ongoing work and shows how that work aligns with external findings, which guides project planning.

**You look after data and prepare it for analysis.** Computational biologists and informatics teams can ask governance questions and assemble curated datasets from Benchling. Those datasets can feed deeper analysis or be shared across teams.

**You report on a program.** Program leads get automatically generated reports that combine Benchling study results with external context or public data, giving a clear view of progress and next steps.

**You oversee several programs at once.** R&D leaders and executives need portfolio-level insights, and the integration helps them spot trends across programs and benchmark against public industry data.

| Role | Typical output |
|---|---|
| Bench scientist, research associate | Data found and summarized |
| Team lead, project manager | Summary of ongoing work |
| Computational biologist, informatics team | Governance answers, curated datasets |
| Program lead | Generated report |
| R&D leader, executive | Portfolio-level insight |